**Sessions that will not start after an update**

After a Claude Desktop update on a Claude for Government device, the sandbox virtual machine behind Cowork shell commands and Advanced file analysis in Chat may refuse to start, because updates often change required components that must be downloaded again. A standard-installer device that lacks those components cannot begin Chat conversations, Cowork tasks, or Code sessions. Devices built with the offline installer variant avoid the problem, since it ships with the components. The host involved is `downloads.claude.ai`, which becomes unreachable when an agency blocks `*.claude.ai`.